**`--cloud <session_id>` for follow-up messages**

This command sends a follow-up to an existing Claude Code cloud session by posting a user event to it, then exits:

```bash
claude -p "<message>" --cloud <session_id> --output-format json
```

In a test loop for a self-hosted environment (public beta, Team and Enterprise plans), the script waits for the first reply before sending it and for the follow-up's reply afterwards. Both replies appear in `$E2E_REPLY_DIR/<session_id>.txt`, which the capture Stop hook on the runner writes once each turn completes.